Funding, investors, investments, acquisitions, exits and revenue each appear in the name of a tool in one Claude plugin: `get_company_funding`, `get_company_investors`, `get_company_investments`, `get_company_acquisitions`, `get_company_exits` and `get_company_revenue`. Six further tool names refer to a profile, competitors, markets, news, outlook and relationships: `get_company_profile`, `get_company_competitors`, `get_company_markets`, `get_company_news`, `get_company_outlook` and `get_company_relationships`. Together these are the 12 `get_company_` tools that the Claude marketplace lists for the CB Insights plugin.